On Amazon Bedrock (bedrock-runtime included), Microsoft Foundry, and Claude Models on Google Cloud (Google managed), the Messages API is the only API listed for preserved thinking, the feature that decides which returned thinking blocks a supported Claude model can use. A second API appears in the listings for Claude Platform on AWS (seven models), the Claude API (nine models), and Claude Models on Google Cloud (Anthropic managed, nine models). That second API is Managed Agents.